**The sample response has `rbac_group_id`, but my rows don't. How do I get it, and can I match it to our spend limits?**

That field is present only when the request grouped by it. Add `group_by[]=rbac_group_id` to your call to the Claude API's List User Activity endpoint (`GET /v1/organizations/analytics/users`), which requires a Claude Enterprise plan and a key with the `read:analytics` scope. The results are then aggregated per RBAC group, and the rows carry the group's identifier. Ungrouped per-member rows omit it.

The value is the tagged form of the RBAC group identifier, written `rbac_group_...`. Its spelling matches the one used by the spend-limits API, so you can line up activity rows with spend-limit data using that identifier.